A travel chat widget has accumulated a tangle of code that spots Claude's tool requests, calls the right function, and sends the answer back. The team wants to delete it while still displaying each step to the traveler.

The beta tool runner in Anthropic's SDKs replaces that code. It is an iterable that yields messages from Claude. On each iteration it checks whether Claude requested a tool use. If so, it runs the tool, sends the result back automatically, and yields Claude's next message. In the Ruby SDK, with `GetWeather` defined as an `Anthropic::BaseTool` subclass:

```ruby
client = Anthropic::Client.new
runner = client.beta.messages.tool_runner(
  model: Anthropic::Model::CLAUDE_OPUS_5_6,
  max_tokens: 1024,
  tools: [GetWeather.new],
  messages: [{role: "user", content: "What's the weather like in Paris?"}]
)

runner.each_message do |message|
  message.content.each do |block|
    puts block.text if block.is_a?(Anthropic::Beta::BetaTextBlock)
  end
end
```

The loop body only displays text, and the runner executes the tool calls.